The developer of a grocery price-comparison site has an agent compile store prices into a CSV and revise it until it passes a quality check. The verdicts are erratic: similar files pass one day and fail the next. Her only stated criterion is "The data looks good."

She is using outcomes in Claude Managed Agents (beta), where a grader evaluates the agent's artifact against a rubric, a markdown document of criteria. The wording of that rubric is the thing to fix. The grader scores each criterion independently, so vague criteria produce noisy evaluations.

The remedy is to structure the rubric as explicit, gradeable criteria, each one something that can be checked against the file:

```markdown
# Price File Rubric

## Columns
- The CSV contains a price column with numeric values
- The CSV contains a store name column
```

She sends the rewritten text as the `rubric` of her next `user.define_outcome` event.